A token is the smallest individual unit of a language model. On earlier Claude models, meaning those that predate the newer tokenizer, one token represents approximately 3.5 English characters. That ratio does not describe Claude 4.7 and later models or Claude Mythos Preview, whose newer tokenizer produces approximately 30 percent more tokens for the same text.